**Credentials in vaults and the risk of sandbox code using a key**

Credentials in vaults are one of three controls in Claude Managed Agents (beta) against code in the sandbox using a credential. The other two are limited networking and approvals for risky actions. A vault secret is kept outside the sandbox, the place where `bash` and file tools run. The risk these controls address is a script that the agent was tricked into running, which could send the agent's key to an outside host or use the key to read every customer's orders.